# `/claude-api preserved-thinking-migration` in Claude Code

`/claude-api preserved-thinking-migration` is a Claude Code command that helps find where your code makes the change that breaks the prefix check. That check belongs to preserved thinking on models such as `claude-sonnet-5-5`: a thinking block fails it when earlier content changed, and the Claude API's 400 error calls the block "bound to a different conversation". Update Claude Code first:

```text
claude update
```

Then, in Claude Code in your code's repository, run:

```text
/claude-api preserved-thinking-migration
```